A climbing gym's booking bot lets Claude call a tool that reserves a class, passing a member name and a number of spots. The developer's C# code casts those arguments straight to `string` and `int`, and the types don't line up.

On the Claude API's beta Messages endpoint, a tool call arrives as a `BetaToolUseBlock`. The Anthropic C# SDK types its `Input` property as `IReadOnlyDictionary<string, JsonElement>`, so each argument is a JSON value stored under its parameter name. Reading one takes two steps: index the dictionary by key, then call the `JsonElement` extractor for the expected type, such as `GetInt32()` or `GetString()`. The block first has to be narrowed from the response's `BetaContentBlock` with `TryPickToolUse`. The keys `spots` and `name` below belong to the gym's own tool:

```csharp
if (block.TryPickToolUse(out BetaToolUseBlock? tu))
{
    int spots = tu.Input["spots"].GetInt32();
    string name = tu.Input["name"].GetString()!;
}
```